Artifacts are the outputs that you create with Claude, Anthropic's AI assistant. They include six kinds: designs, decks, living documents, code, diagrams, and interactive tools. A plan condition applies to three of them, since designs, decks, and living documents are available on paid plans. Saving artifacts in the Artifacts tab is likewise a paid-plan feature.